An e-learning company's course-enrollment helper captures the screen before every click so the model can work out where a link sits. The developer wants to skip that extra step for ordinary links and buttons.

The browser use tool on Claude Platform (`browser_toolset_20260801`) has a member tool for this, `read_page`. Claude can call it with an input such as `{"filter": "interactive"}`, and the application returns text in which every element carries a reference:

```
link "Documentation" [ref_1]
link "Getting started" [ref_2]
textbox "Search docs" [ref_3]
button "Search" [ref_4]
link "Pricing" [ref_5]
```

A reference is the bracketed label that identifies an element. Once Claude holds this list, its next turn can click `ref_2` to open the getting-started page, with no need to locate the link in a screenshot first. The helper's executor, the code that drives the browser, produces this text.